To move faster, an engineering team should take quality practices out of individual heads and encode them where Claude can act on them, such as in a skill, in a CLAUDE.md or in another set of instructions. Automating quality this way is what ultimately allows greater speed, so choosing between quality and speed is a false dichotomy. That was the view Anthropic's Boris Cherny, who created Claude Code, put forward when he interviewed Spotify's Chief Architect and VP of Engineering, Niklas Gustavsson, for the Office Hours series.